**What does my script actually get handed when a Claude Code turn fails with an API error?**

A `StopFailure` hook, which Claude Code runs when an API error ends the turn, receives the common input fields plus three of its own. `error` names the type of error, and it is the value that a matcher filters on. `error_details` is optional and carries extra information when any is available. `last_assistant_message` is optional as well, so write your script to cope with either one missing. For a rate limit, those fields look like this:

```json
{
  "hook_event_name": "StopFailure",
  "error": "rate_limit",
  "error_details": "429 Too Many Requests",
  "last_assistant_message": "API Error: Rate limit reached"
}
```

Command hooks read this JSON from stdin.